**We archived a customer's user profile a while ago and they've come back. Can I pass the old ID when they reconnect through Claude Platform OAuth? Also, does each of their employees approve separately?**

An archived profile doesn't qualify. In a pushed authorization request (PAR) for Claude Platform OAuth (beta), `user_profile_id` must identify a user profile that belongs to your own organization, represents the customer and isn't archived.

Approval happens at the organization level. The request sends `connection_type=organization_shared`, which means an administrator approves the connection for a whole organization. It also sends `connection_auth_target=platform`, which routes the connection's requests to the owner of the OAuth app.